**Q: When did all Max subscribers get Claude in Chrome? What had changed by then?**

A: November 24, 2025. After three months of testing, Anthropic made Claude in Chrome, its browser extension, available in beta to all Max plan subscribers. Since the research preview that began in August 2025, it had shipped updates including scheduled tasks, multi-tab workflows and smarter navigation on sites people use every day. The plan name needs some care: an editor's note on Anthropic's "Piloting Claude in Chrome" post says that mentions of Max in the post from before October 30, 2026 include what are now the Max and Ultra plans.